**`description` and `argumentHint` on a Claude Code mod command**

`description` and `argumentHint` are fields of the `$.command.register` call in a Claude Code mod, and they control what the user sees of a command before running it. The `description` appears next to the command in the list that opens when the user types `/`. The `argumentHint` shows in the prompt once the user has typed the command and a space. With this JavaScript registration, made in a `session.start` hook, the prompt reads `/standup [days]`:

```javascript
await $.command.register({ name: 'standup', description: 'Summarize what changed today', argumentHint: '[days]' })
```